# Checklist: before you delete or close a Claude account

A Claude data export is not a full backup of your artifacts. Work through these items while the account is still active.

- [ ] **Know what the export omits.** It lists artifacts as links and leaves out their text, files, saved data, comments, and earlier versions, plus any files uploaded to them. Your export may still contain saved data for now, because Anthropic is removing it from exports and the change may not have reached you.
- [ ] **Open each artifact you care about.** A link from the export opens only when you are signed in with an active Claude account that has access to the artifact. It won't open if the artifact is no longer available.
- [ ] **Make your own copy.** With the artifact open, export or download it, if that option is available.
- [ ] **Finish saving first, then close.** After deletion or closure you can't open the links, and the export emailed when a personal account closes has no artifacts in it.

One item remains for after a personal account has closed.

- [ ] **Deal with the closure email quickly.** You can't repeat an export that was sent because your personal account closed. If its link has expired or won't open, contact Support soon, since the export can't be sent again once the account's data is deleted. An owner of your organization may need to reach out for you.